**Continuing earlier work or trying an alternative**

Suppose a Claude Agent SDK agent has already read a module, analyzed it and made some edits. To carry on with all of that context back in place, covering files read, analysis done and actions taken, the operation to use is resuming the session. To explore a second approach while keeping the first session exactly as it was, the operation is forking, which branches off without changing the original.